**Q: We serve Claude Code to our SSH hosts from an internal mirror. What did we need in place for the 2026-12-01 Claude Desktop release?**

Claude Code 2.1.334. Claude Desktop v18.19841.1 (2026-12-01) changed the Claude Code version that SSH hosts need to that number. Administrators who install Claude Code on their SSH hosts themselves, or serve it from their own mirror as you do, had to add 2.1.334 before computers updated. Until it was added, updated computers might not start or reach SSH sessions on those hosts.

The requirement changed again soon afterwards: v18.35363.2 (2026-12-04) needed Claude Code 2.1.335 and a new SSH helper version.